**Q: Lots of people watch on a phone with the volume off. Does the Instagram Reels Skills - Automations.app plugin have anything for checking that my video still makes sense that way?**

Yes. The skill for that is `reels-accessible-audio-text`, one of the 12 instruction-only skills in this Claude marketplace plugin. According to its listing, it reviews five things: captions, overlays, narration, the sound mix and rights. The stated purpose of the review is that the Reel remains understandable under the two conditions you describe, on small screens and with the sound muted. Its scope therefore takes in the text shown on the video and the audio, with rights reviewed alongside them.